An IT manager at a regional utility, Helen is deciding whether one Claude Code add-on could help several people on her team. One colleague handles backups, another watches for slow queries, and a third writes application code against SAP HANA. She needs a map of what is covered.

The SAP HANA CLI plugin from the Claude marketplace groups its key capabilities into eight categories: schema exploration, object inspection, data tools, performance monitoring, security, backup & recovery, system administration, and developer tools. Helen can match these to her staff. Backup & recovery fits the first colleague. Performance monitoring, which includes expensive statements and blocking sessions, fits the second. Developer tools, which include code templates and test data, fit the third. Altogether the plugin brings 150+ SAP HANA database tools into Claude Code, for both SAP HANA Cloud and on-premise databases.